The promise check is step 5 of the `handbook-updates` skill in Anthropic's employment-legal plugin. It asks whether a handbook change reduces something the old version promised. When it does, the skill's instruction to Claude is: "Flag this. Don't block it — but flag it." The output template has a promise check heading where a benefit reduction gets a flag and a jurisdictional risk note.